Handling a whole document workflow inside one Claude conversation, with no need to switch away from it, is what the Claude Marketplace listing for PandaDoc promises. The stated step for getting there is to connect a PandaDoc account. Once that link is made, the listing says, the work of creating, sending and tracking documents for signature happens in the chat.